Five to ten deals make up a suitable set of precedents when each comes from the same industry, dates from the last 3-5 years and falls between 0.5x and 2x the target's size; announced and closed deals are both covered. Each can be tabulated by date, target, acquirer, deal value, last-twelve-months EV/Revenue and EV/EBITDA, premium and rationale, with medians underneath. These search criteria and the sample table layout are given to Claude for the optional M&A step of Task 3 in Anthropic's initiating-coverage skill, in the anthropics/financial-services repository.